**Q: Since `dashboard_zr:read:admin` is the Zoom Rooms scope, it should list every Zoom Rooms Dashboard API, right?**

No, it lists only three. The classic OAuth scopes reference in the Zoom plugin for Claude (anthropics/knowledge-work-plugins) describes `dashboard_zr:read:admin` as "View all users' Zoom Room usage statistics and information". Its associated APIs are List Zoom Rooms, Get Zoom Rooms details and Get top 25 issues of Zoom Rooms. Two similarly named APIs, Get issues of Zoom Rooms and Get top 25 Zoom Rooms with issues, are not listed under it. Those two appear under `dashboard_home:read:admin`, as well as under the broad `dashboard:read:admin` and `dashboard:master` scopes.